**`anthropic-version` and `anthropic-beta` on List Bundle Targets**

`anthropic-version` and `anthropic-beta` are the two optional headers defined for List Bundle Targets, the beta Claude API endpoint that lists the Slack channels and workspaces a Claude Tag Bundle is attached to. The first is a string. The second is an array of AnthropicBeta values. The documented example call sets them as follows:

```
anthropic-version: 2026-10-21
anthropic-beta: experimental-claude-tag-2026-10-21
```